A developer at an online language school has been asked to let teachers split a class of students into small conversation groups from inside the school's own app, and she doesn't want to read the whole Zoom documentation tree first. The Zoom plugin in Anthropic's knowledge-work-plugins GitHub repository, at `partner-built/zoom-plugin`, addresses this kind of task. It is a Claude plugin for planning, building and debugging Zoom integrations.

The feature she needs is called breakout rooms, which allow hosts to split meeting participants into smaller groups. The plugin's meeting-sdk skill includes a Breakout Rooms reference at `skills/meeting-sdk/references/breakout-rooms.md`. It covers the SDK APIs for creating, managing and controlling breakout rooms programmatically in Zoom meetings, and it opens with a table of how well each platform supports them.